A Microsoft Foundry user who pins Claude Code to a certain older model may see a warning that it was retired, and step-downs to older models halt before they reach it. Both behaviors date from November 25, 2026, when Claude Code 2.1.332 started treating three models as retired on Foundry. The models affected were Opus 4.1, Opus 4 and Claude Sonnet 4.